**How to disable a Claude model for a whole Enterprise organization**

This procedure uses model access settings, the Claude Enterprise plan feature for controlling which models members can use. You need to be a Primary Owner, an Owner, or a member whose custom role grants the Identity & Access permission.

1. Open Organization settings > Models and find the model under Model access.
2. Click the role dropdown and deselect the roles that have access. Do this before touching the toggle.
3. Switch the model's toggle off.
4. Click "Save."

The save can be held up by one dependency. If any custom role uses this model as its default, you are prompted to change that role's default, and the change can't be saved until you do.

To enable a model, work in the opposite order: switch the toggle on first, select the roles that can access the model from the role dropdown, and click "Save."

**What happens to work in progress**

A member may have an open conversation or session on the model you disabled. That conversation falls back to the member's default model the next time they open it. A member who sends a message while you are making the change sees an error saying the model isn't available, along with a prompt to switch.

**A model you cannot disable**

This procedure does not work on Haiku models. They remain available to every member of the organization, so nobody is left without a model to use, however many others you switch off.